**It's listed, but Claude can't read it**

*Our design system shows up in Claude Desktop on third-party (3P), yet Claude can't read it when I ask for a deck. Inside the plugin I called the folder `brand`. I figured any name would do.*

The name matters. When a design system (your brand and style templates for designs and slides) appears but Claude can't read it, check that its folder inside the plugin is named exactly `design-system`. Rename `brand` so that the plugin looks like this:

```text
acme-design-system/
  .claude-plugin/
    plugin.json
  design-system/
    README.md
    tokens.json
    tokens.css
    fonts/  assets/
```

Raise `version` in plugin.json whenever you change the files. For a Git marketplace, `ref` is a full 40-character commit, so set it to one that includes the rename.